**Decision Guide: Which Mercury Plugin Tools Fit a Financial Question?**

The Mercury plugin for Claude, found in the Claude marketplace, offers tools (named operations supplied by the developer) for several parts of a Mercury account. This guide sorts three kinds of question by the tool names that correspond to them.

**If the question is about accounts,** the relevant names are `getAccounts` and `getAccount`, plus `getAccountStatements` for statements and `getCashflowSummary` for a cash flow summary.

**If the question is about transactions,** three tools apply: `listTransactions`, `getTransactionById` and `updateTransaction`.

**If the question is about treasury or investments,** a separate set of four tools covers it. Treasury has `getTreasury` and `getTreasuryTransactions`. Investments have `getInvest` and `getInvestActivity`. The word "transactions" therefore shows up in two places, once in the general `listTransactions` and again in the treasury-specific `getTreasuryTransactions`.

**If the question is whether to add the plugin at all,** the marketplace page gives this advice: "Only use plugins from developers you trust." It explains that the choice of tools a developer makes available is outside Anthropic's control, and that Anthropic cannot verify that the tools will work as intended or that they won't change. That caution bears on every name in this guide, since these are tools that the developer makes available and Anthropic cannot confirm they will stay the same.